List Connector Request Requesters, the Claude API endpoint that shows which members asked for a directory connector, accepts two kinds of credential. One is an Admin API key holding the `read:connectors` scope or the `read:org_audit` scope. The other is a Compliance Access Key holding `read:compliance_org_data`, a scope that works here only while the Compliance API is enabled. The endpoint is in the beta Connectors API, available solely to Claude Enterprise organizations that do not have HIPAA readiness enabled.